The datapack-builder skill, published in the investment-banking plugin of Anthropic's financial-services repository, gives four instructions for asset sales or impairments when normalizing EBITDA. Gains and losses on asset sales are excluded from operating EBITDA. Impairment charges are removed if they are truly non-recurring. The data pack documents which assets were sold or impaired and why, and revenue is adjusted if those assets generated operating income.